A couple writes to a wedding seating-chart service asking why the agent put two cousins at separate tables last week. The developer never built any logging and assumes the exchange disappeared when the run finished.

With Claude Managed Agents (beta), it is still there unless somebody removed it. A session is a stateful resource, and its transcript persists until you delete it. A Developer or Admin can open `platform.claude.com/sessions` in the Claude Console, select the session, and read the transcript with its thinking, tool calls and message text.

The same persistence means that removal is the developer's job: a transcript that the service no longer wants stays stored until the team deletes it. Managed Agents is not eligible for zero data retention (ZDR). The only exception is self-hosted Managed Agents under Legacy ZDR.